**`resumption` tokens and waiting tool calls in eager mode**

A `resumption` token (beta) continues a turn in the Anthropic Python SDK tool runner. When the runner uses `run_tools_eagerly=True` with `stream=True` and the continued turn has tool calls waiting, those calls are held. No call of that reply runs until your loop body ends. At that point the held calls run, even if an earlier runner already ran them.